A founder is estimating costs for a tool that answers questions about travel brochures. Her spreadsheet has a row for uploading each brochure to Claude Platform and a row for cleaning up old ones. It has no row for asking about a stored brochure, because she assumes that the file's content is paid for once.

Billing for the Claude Files API works the other way around. File operations are free: uploading, listing and deleting cost nothing. The charge comes when a file is used. A Messages API request that references a file by `file_id` has that content billed as input tokens, the units in which a request's input is counted.

She can set the upload and cleanup rows to zero. The row to add is per request: a brochure referenced in ten messages is billed as input in those messages. The Files API saves repeated uploads, while the content used remains billable.